**My scoring cell can't find its data. Where does the Claude Cookbook knowledge graph notebook load its test labels from?**

The Python notebook "Knowledge graph construction with Claude" (Claude Cookbook, published March 23, 2026) scores entity extraction with two files: `sample_triples.json`, a hand-labeled gold set of correct answers, and `alias_map.json`, which normalizes name variants to the gold names. It looks in `data/` first, which works when the kernel starts in `capabilities/knowledge_graph/`. If `data/` doesn't exist, it falls back to a path relative to the repo root. Launch the kernel from one of those two places.

```python
import json
from pathlib import Path

data_dir = Path("data")
if not data_dir.exists():
    data_dir = Path("capabilities/knowledge_graph/data")
with open(data_dir / "sample_triples.json", encoding="utf-8") as f:
    gold = json.load(f)
with open(data_dir / "alias_map.json", encoding="utf-8") as f:
    ALIASES = json.load(f)
```